PgBouncer transaction mode creates a version conflict when upgrading self-hosted Claude Managed Agents to 0.20.0. This applies to servers that reach the database through the PgBouncer connection pooler in that mode, Azure's built-in PgBouncer included. Release 0.20.0 needs PgBouncer 1.26 or later in transaction mode; otherwise agents' sessions can end permanently. The old release, however, can stall behind 1.26 or later. Leave transaction mode before the upgrade, and go back to it, on PgBouncer 1.26 or later, only when you're sure you'll keep 0.20.0.